**Q: Will calls to a tool that I introduced in a system message come back in some different format? I'm wondering whether my response parser needs a second branch.**

No second branch is needed. On the Claude Messages API with the `inline-tools-2026-09-15` beta header, a tool defined by value (a `tool_definition` inside a `tool_addition` block) is callable from that position onward, the same way as a tool declared in `tools`.

Suppose a request to `claude-opus-5-6` opens with the user asking "How many orders shipped yesterday?", followed by a `role: "system"` message defining `db_query` with a required `sql` string. The response's `content` can then include an ordinary `tool_use` block:

```json
{
  "type": "tool_use",
  "id": "toolu_01A09q90qw90lq917835lq9",
  "name": "db_query",
  "input": {
    "sql": "SELECT COUNT(*) FROM orders WHERE shipped_at::date = CURRENT_DATE - 1"
  }
}
```

In Python, the usual loop picks it up:

```python
for block in response.content:
    if block.type == "tool_use":
        print(block.name, block.input)
```